The `workflows` block of a `multiagent_20261001` config has a roster of its own in Claude Managed Agents (beta). It lists the agents available to workflow runs, which handle work with many pieces, and it can be shorter than the `subagents` roster used for direct delegation. In the Python SDK config below, with `reviewer` and `test_writer` created beforehand, runs get the reviewer alone, while the lead can still spawn the test writer or a copy of itself directly.

```python
multiagent={"type": "multiagent_20261001",
            "subagents": {"type": "enabled",
                          "predefined_agents": [reviewer.id, test_writer.id, {"type": "self"}],
                          "inline_agents": {"type": "disabled"}},
            "workflows": {"type": "enabled", "predefined_agents": [reviewer.id],
                          "inline_agents": {"type": "disabled"}}},
```